Listing the certificates of one tunnel is done in the Claude API's beta organization reference with a GET request whose only path placeholder is the tunnel identifier, `{tunnel_id}`.

```
GET /v1/organizations/tunnels/{tunnel_id}/certificates
```

The reference files this call under MCP tunnels and labels it deprecated. Its documented name is List Tunnel Certificates.